Stateful load balancing is not fault tolerant, according to SEP-2322, a Model Context Protocol (MCP) proposal created 2026-02-03 with Final status. The approach uses cookies to keep a client's requests on one server instance, so when that instance goes down all state is lost and the tool call has to start over from scratch. For ephemeral tools, which accumulate no server-side state, this doesn't necessarily matter. For persistent tools, which do accumulate state on the server, it is an issue.